Displaying, logging and debugging a Model Context Protocol (MCP) connection all depend on knowing which software is at each end and which version it runs. Protocol version `2026-07-28` exchanges that identity in `_meta` objects. A client, such as `example-client` at version `1.0.0`, should name itself in the request's `_meta` under `io.modelcontextprotocol/clientInfo` unless it is configured not to. The server reports its own name and version in the result's `_meta` under `io.modelcontextprotocol/serverInfo`.